Three rounds in a row of well-aimed edits, and the test score of a Claude-powered app still sits inside the noise band, where its movement cannot be told apart from run-to-run variation. Two such rounds are already enough to count. A fourth content edit is the wrong response at this point. The better use of one round is sorting the remaining eval failures by cause. The `/claude-api hillclimb` workflow treats this pattern as a stalled loop and calls the response a categorization round.